**How do I say which workspace a Ruby request belongs to?**

*Our team gave me a Claude API key that isn't tied to any single workspace. Is there something extra I need to send from the Ruby SDK?*

Yes. With a key that isn't scoped to one workspace, the request must name a workspace. In the Anthropic Ruby SDK you do that with `workspace_id:`, passed on each `create` call:

```ruby
message = client.messages.create(
  model: :"claude-opus-5-6",
  max_tokens: 16000,
  workspace_id: "wrkspc_...",
  messages: [{ role: "user", content: "What is the capital of France?" }]
)
```

Replace `wrkspc_...` with your workspace's ID. Sending it on the first call doesn't cover later ones, so include it in every `create` you make with that key.